The Anthropic SDK picks a Claude Managed Agents beta header according to the namespace being called. For agents, sessions and similar resources it chooses `managed-agents-2026-04-01`; for Memory Stores it chooses `agent-memory-2026-07-22`, which it sets on all `client.beta.memory_stores.*` calls without being asked. Code that forces `managed-agents-2026-04-01` onto one of those memory store calls ends up sending two headers, and the request fails with a 400.